**Our firewall notes say Claude Desktop's essential telemetry only needs the Datadog hosts. We've disabled auto-updates and nonessential telemetry. Is that list still complete?**

It is out of date. In third-party (3P) deployments, Claude Desktop v2.7032.0 (2026-09-22) changed performance timing telemetry, which is part of essential telemetry, to go to `claude.ai` first instead of straight to Datadog. Essential telemetry therefore needs `claude.ai` too. Most configurations already had that host on their network requirements list under auto-updates or nonessential telemetry. Yours is the other case: a configuration that sets `updateViaUpdatesHost` or `disableAutoUpdates` together with `disableNonessentialTelemetry` now lists `claude.ai` under essential telemetry. Don't drop the Datadog intake hosts, because they stay on the list as the fallback route.